The `user_ids[]` query parameter restricts the Claude API's List Effective Spend Limits report to particular members. It is an optional array of tagged user IDs, which have the form `user_...`, and it holds at most 100 entries. The endpoint is a beta organization endpoint that works for Claude Enterprise organizations and not for Claude Console organizations.

```bash
curl -G https://api.anthropic.com/v1/organizations/spend_limits/effective \
    -d 'user_ids[]=user_01WxYzAbCdEfGhJkMnPqRsTu' \
    -H 'anthropic-version: 2026-10-21' \
    -H "Authorization: Bearer $ANTHROPIC_API_KEY"
```